The `name` field of each header in a Claude Tag `bearer` credential, the Bundle credential type that adds HTTP headers to Claude's request, has limits. It can't be `Connection`, `Content-Length`, `Host`, `Keep-Alive`, `TE`, `Trailer`, `Transfer-Encoding` or `Upgrade`, and it can't start with `Proxy-`. A single credential also can't use a name twice. Because the API ignores case in names, writing the second one as `AUTHORIZATION` instead of `Authorization` still counts as a repeat. The Claude Tag API is a beta restricted to Claude Enterprise organizations.